Every month, a platform engineer emails her colleagues a reminder to pick the company's organization when Claude Desktop asks them to sign in with Claude Console. A few still pick another one. Her fleet mixes macOS, Windows and Linux machines on different app versions.

Claude Desktop 5.11492.0 or later can refuse those sign-ins itself. She lists the allowed organization IDs in `forceLoginOrgUUID` and sets `enforceConsoleSignInOrgList` to `true` in the same managed profile. Both keys are needed, since `forceLoginOrgUUID` alone doesn't limit Claude Console sign-in.

Order matters: she updates every device first. Versions before 5.11492.0 ignore `enforceConsoleSignInOrgList`, so the limit wouldn't apply to them, and on Linux they treat the key as an error in `managed-settings.json`. She also tells users what changes before she turns it on, and she delivers the whole profile as machine policy (`HKLM`) on Windows or as a machine profile on macOS.